**The `~~category` placeholder in the HR plugin**

`~~category` is the notation that files in the HR plugin (`human-resources`) of Anthropic's knowledge-work-plugins GitHub repository use in place of a product name. It stands for whatever tool the user connects in that category. The placeholder `~~HRIS`, for a human resources information system, might mean Workday, BambooHR, or any other HRIS that has an MCP (Model Context Protocol) server. The word after the two tildes names the kind of tool, and the user's own connection determines which product it refers to.